Yuki's team keeps its components in Figma and its usage guidelines in a wiki. She is tired of pasting screenshots into a chat and then copying finished write-ups back by hand, and she asks whether Claude can work with those tools itself.

The design-system skill in Anthropic's Design plugin covers this when connectors are available. If a design tool is connected, the skill tells Claude to audit components directly in Figma, checking naming, variants and token usage, and to pull component properties and layer structure for documentation. If a knowledge base is connected, it tells Claude to search for existing component documentation and usage guidelines and to publish updated documentation to the team's wiki. Each set of steps depends on its own connector, so Yuki needs both connected to drop both manual chores.